`user.id` on Claude API spans comes from an OpenTelemetry baggage entry sent by the Anthropic SDK, and several conditions govern whether it appears. The W3C baggage propagator must be registered with OpenTelemetry in every language except C#. TypeScript additionally needs a registered context manager. The ID can't contain an email address. For an organization that has a HIPAA or FERPA data-handling restriction with Anthropic, the API doesn't set `user.id`.